The month-end-prep skill, from Anthropic's small-business plugin, treats accounting ledgers as peers, which means any connected ledger can run the close. When two ledgers are connected, the skill gives Claude three rules: ask which ledger holds the books being closed, read the other one only for what it uniquely holds, and never sum a figure across both.